**Sales & Marketing versus G&A: two expense schedules in the initiating-coverage skill**

Anthropic's financial-services repository includes an equity-research plugin with a skill called initiating-coverage. Task 2 of that skill, Financial Modeling, has Claude build an Excel model of a company, and Step 3 of the task covers operating expenses. Two of its templates, Sales & Marketing (S&M) and General & Administrative (G&A), are nearly identical in shape.

| Row | S&M template | G&A template |
|---|---|---|
| Headcount | S&M Headcount | G&A Headcount |
| Compensation per head | S&M Comp per head | G&A Comp per head |
| Personnel costs | S&M Personnel Costs | G&A Personnel Costs |
| Marketing | Marketing Spend | no such row |
| Other costs | S&M Other Costs | G&A Other Costs |
| Total | Total S&M | Total G&A |
| Ratio | % of Revenue | % of Revenue |

The one structural difference is marketing spend. S&M gives it a row of its own between personnel costs and other costs, while G&A moves directly from personnel costs to other costs. Both schedules close by expressing the total as a percentage of revenue.

Across the top, the two templates share nine annual columns. Four hold actual results, 2021A through 2024A, and five hold estimates, 2025E through 2029E. The same headings appear on the income statement and cash flow templates later in Task 2.

Depreciation and amortization (D&A), the item that follows G&A in Step 3, is handled differently from either schedule. It has no headcount table. Instead, the workflow gives Claude three instructions: link D&A to the capital expenditure (CapEx) schedule, take the depreciation rates from the Assumptions, and calculate D&A for each year.